# Decision guide: does a failed MCP tunnel setup need a new token?

The setup component of an MCP tunnel in Claude Enterprise uses a credential called a setup token. When setup fails and a status follows `registering certificate` in its log, the status and message together show whether a fresh token helps.

**Run setup with a new token when:**

- The status is 401 and no forward proxy removes the `anthropic-beta` header. The setup token is no longer valid, or it is another credential, such as a connect token or a Developer API key.
- The status is 403 with `Permission denied`. Either another API key was stored, or the plan or compliance configuration rules out tunnels.
- The status is 404 with `Tunnel not found` and your tunnel ID matches the tunnel's page in claude.ai. The token belongs to another tunnel.
- The log says `it has no credential`.

**Fix something else, then run setup again, when:**

- A forward proxy strips `anthropic-beta` and causes a 401. Make it pass the header.
- `Tunnel not found` appears and the IDs differ. Correct your ID.
- A 404 carries another message. Use images that passed release verification, and check that any forward proxy passes `anthropic-beta`.
- A 403 carries a message other than `Permission denied` or `Tunnel management API is not enabled`. A new token doesn't help, so check each restriction that the organization uses, including the IP allowlist and Tenant Restrictions.
- A 400 names a disabled or revoked customer-managed encryption key. Have the key turned on again.

**Wait** on a 503, and run setup later with the same token.

**Contact the Anthropic account team** for a 403 with `Tunnel management API is not enabled`, or for a 400 about the organization's configuration.